**Q: Session stuck at `budget_reached` in Claude Managed Agents. Sent another `user.message`. Waited an hour. Nothing. How do I wake it?**

Change the session's budget or remove it. Those are the only ways to resume a session whose `session.status_idle` event carried the `stop_reason` `budget_reached`. Sending more messages will not restart it, and neither will waiting.

The state is not terminal, so the session can continue once the budget is dealt with. If you change the amount, note that it is expressed in cents: "500" is $5. Meanwhile, your client should not sit in its event loop. `budget_reached` is a stop reason other than `requires_action`, so the loop should break on it.